`gap-surfacer` is a reference skill in the Regulatory Legal plugin for Claude. It is the shared gap- and comment-tracker framework that backs two of the plugin's commands:

```
/regulatory-legal:gaps
/regulatory-legal:comments
```

The framework tracks open policy gaps along with their remediation status, and it ingests gaps from `policy-diff`. The plugin's marketplace listing labels the skill "Reference."